**`autoModeEnabled` and `disableAutoMode` when the Auto row is unavailable**

`autoModeEnabled` is the key behind Claude Desktop's **Allow Auto mode** setting, and `disableAutoMode` is a key that Claude Code managed settings on a device can set. These two are what to check when the **Auto** permission mode can't be selected in a Code session on an LLM gateway deployment. The symptom is an **Auto** row that is missing or that shows `Disabled by your organization`. Confirm that `autoModeEnabled` isn't `false`, and confirm that the device's Claude Code managed settings don't set `disableAutoMode`.